Giving a custom role every admin permission that an Owner has, on the Claude Enterprise plan, is open to Owners, Primary Owners, and custom roles whose Identity & Access permission is "Can manage." From Organization settings > Roles, that person opens an existing role or clicks "Add role," moves to the Permissions tab, enables the beta permission named Owner access, and finishes with "Save role." Only users with the "Custom" role who belong to one of the role's assigned groups receive the access.